**We already agreed to pull production logs for our Claude app's eval. When do we decide whether the cases can be committed?**

Confirm it at the input-approval step, when the app's owner reads the proposed inputs and says whether they represent real traffic. If those inputs came from production data, that review is also the point to confirm the owner is comfortable with this exact set living in the repository. An earlier check happens before pulling anything, when you establish that the logs are usable in practice and can be kept. The approval step is more specific, because the actual cases are now in front of the reviewer. Ask both questions together: are these inputs representative, and is this particular set fine to keep in the repo?